Claude for Apple Watch follows the voice-recording sharing choice made on your iPhone. That choice decides whether audio from voice conversations is shared with Anthropic, an option on Free, Pro, Max and Ultra plans. If the iPhone is set to "Ask each time," the watch doesn't ask, so nothing is shared, and any recording is typically deleted within two days.